An online retailer's returns assistant scales its server count with traffic. The on-call engineer stopped the servers to restore from a backup, ran the normal deploy command afterward, and now sees zero replicas. Nothing is serving requests.

This is known behavior in self-hosted Claude Managed Agents on Kubernetes. When autoscaled servers are stopped for an upgrade, a rollback, or a restore, the server's usual `helm upgrade` command leaves them at zero replicas.

Starting them takes two runs of that command in a row. The first run adds `--set server.autoscaling.enabled=false --set server.replicas=2`. The second, made once the servers are ready, omits those options and turns autoscaling back on. The case applies when both conditions hold: the servers are autoscaled on Kubernetes, and they were stopped for one of those three operations.